**Comparing cost levers for an agent on Claude Opus 4.8 that codes and operates a screen**

Some developer tools combine a chat-style coding session with computer use, where Claude Opus 4.8 receives screenshots of an application. Spending in such a tool can be adjusted in several places, and each has its own trade-off.

| Lever | What is known for Claude Opus 4.8 | Caution |
|---|---|---|
| Screenshot size, upper limit | Computer use works across resolutions up to 2576px / 3.75MP | This figure is the maximum |
| Screenshot size, balanced | 1080p balanced performance and cost well in internal testing | Ideal settings depend on your use case |
| Screenshot size, economical | 720p or 1366×768 cost less and perform strongly | Meant for particularly cost-sensitive workloads |
| Effort setting | Trying different settings can help tune computer use behavior | Effort trades capability for speed and lower cost |
| Number of user turns | Interactive sessions tend to use more tokens, mainly from added reasoning after user turns | That reasoning has benefits |

The last row is easy to misread. The reasoning that Claude Opus 4.8 adds after user turns raises token usage, yet in long, interactive coding sessions it can also improve long-horizon coherence, instruction following and coding capability. Those tokens are one side of a trade and not pure overhead.

For the screenshot rows, a team that currently sends images near the maximum can try 1080p first, then 720p or 1366×768 if cost pressure is high. The internal results are a starting point, and the team's own tests determine which resolution and effort settings fit its workload.